Getting from a business goal to a focused brief for an organic Facebook Page post, with a single reader outcome and measurable evidence, is the job of one of the 12 Agent Skills in the Facebook Posts Skills - Automations.app plugin. The Claude marketplace listing calls that skill facebook-post-editorial-brief. It covers only organic Page posts and leaves out Ads, Reels and publishing.